`mcp-client-2026-09-15` is a beta header for Claude's MCP connector that is not listed for Claude Platform on AWS or Microsoft Foundry. The connector is the beta feature that links the Messages API to remote Model Context Protocol (MCP) servers, and a beta header is required to use it. On those two platforms, a Messages API request sends either `mcp-client-2026-11-21` or `mcp-client-2025-11-20`. The `mcp-client-2026-09-15` value is listed for the Claude API and Claude Models on Google Cloud (Anthropic managed).